**Placement and authority of a mid-conversation system message**

A mid-conversation system message sits directly after a user turn in the `messages` array of the Claude Messages API, on supported models only. Later requests keep it where it was inserted. Its authority equals that of the top-level `system` field, and the prompt cache for earlier content stays valid.

```python
messages=[
    {"role": "user", "content": "Hello, Claude"},
    {"role": "assistant", "content": "Hello!"},
    {"role": "user", "content": "Can you describe LLMs to me?"},
    {"role": "system", "content": "Keep answers under three sentences."},
]
```